`client.messages.create()` in the Python SDK needs three changes when a forced `get_weather` call moves to Claude Sonnet 5.6. The tools gain `"strict": True`, the old `tool_choice={"type": "tool", "name": "get_weather"}` becomes `auto`, and the user message names the tool. Here `tools` is your list of tool definitions:

```python
client.messages.create(
    model="claude-sonnet-5-6",
    max_tokens=1024,
    tools=[{**tool, "strict": True} for tool in tools],
    tool_choice={"type": "auto"},
    messages=[
        {
            "role": "user",
            "content": "What's the weather in Paris? Use the get_weather tool.",
        }
    ],
)
```

In real code, also pick an effort level and leave room for thinking. Otherwise the response can end before the tool call.